Priya has just added a new business assistant to Claude for her catering company. She has a short break before an afternoon delivery and no idea what to type first.

After installing Anthropic's Small Business plugin, the thing to say is "get me started." That phrase begins a 15-minute setup with four parts. It connects her first two tools. It proves value with one real run. It learns her business. It also captures her brand, so that every report comes out in her company's colors. From then on Priya does not need a special phrase, and she just describes what she needs, such as "Cash forecast" or "Go through my email."